**Why is Claude looking in `/memories` before doing my task?**

*Odd behavior: with the memory tool in my request, `claude-opus-5-6` asked to view `/memories` first, although my prompt never mentioned it. Did I misconfigure something?*

Your setup is fine. On Claude 4 and later models, including `claude-opus-5-6`, enabling the Claude API memory tool makes Claude check its memory directory automatically before it starts a task. That first look is how it finds out whether earlier work exists. While working, Claude saves what it learns in files under `/memories`, and in later conversations it reads those files back to continue from where it left off. Since the tool is client-side, your application has to answer the `view` request with the directory contents in a `tool_result` block.